Claude Code cloud sessions are able to reach the user's own computer, where they can work with files and run commands. Anthropic's Claude changelog entry of November 30, 2026 attaches a condition to this ability: the Claude desktop app has to be open and connected on that computer for the cloud session to act there. The capability was released in research preview.